A podcast producer records panel interviews over Zoom and asks her technical assistant for 48kHz stereo sound, with each guest kept separate. He needs to know where those choices are made and at what point in the code.

With the `@zoom/rtms` SDK, which receives Zoom RTMS media, audio parameters go into `client.setAudioParams({...})`, and that call comes before `client.join(payload)`. The SDK Quickstart in the partner-built Zoom plugin (anthropics/knowledge-work-plugins repository) has an example that matches her request: raw audio, the OPUS codec, 48kHz, stereo, one stream per participant, 20ms chunks and 960 samples per frame. Stereo works only with OPUS.

```javascript
const client = new rtms.Client();

client.setAudioParams({
  contentType: 2,    // RAW_AUDIO
  codec: 4,          // OPUS (default)
  sampleRate: 3,     // 48kHz
  channel: 2,        // Stereo (only with OPUS)
  dataOpt: 2,        // AUDIO_MULTI_STREAMS (per-participant)
  duration: 20,      // 20ms chunks
  frameSize: 960     // Samples per frame
});

client.join(payload);
```